**Troubleshooting: "I hit my Claude Pro limit in the middle of a task"**

**Situation.** You subscribe to Claude Pro, you have reached the Pro usage limit, and you want to keep working instead of waiting for your session to reset.

**One way forward.** Upgrading to Claude Max, the paid individual plan with 5x and 20x usage tiers, removes the wait. Log in to your Claude account, select "Upgrade to Max," choose either the 5x or the 20x tier, and confirm the upgrade.

**Why this helps right now.** The move from Pro to Max is not deferred to a later date; it applies immediately. Your usage also starts fresh under the Max limits at that moment. Having exhausted the Pro limit therefore no longer blocks you, and you can continue using Claude before the session would have reset.

**What it does to your bill.** The day you upgrade becomes the first day of a new billing cycle. You pay for one full Max billing cycle, reduced by a prorated credit, meaning an amount that corresponds to the time still unused on your Pro plan.

**If the charge shows no reduction.** Check how you originally subscribed. Subscriptions bought through Google Play follow a different rule: the upgrade is charged at the new plan's full price, and the unused value of the old plan comes back as extra days on the new one. In that case the absence of a discounted charge is expected.